**I keep hitting the compute limits in Claude Science and want to tell someone. Where do I write, and should I attach my draft results so they see the problem?**

Email claude-science-feedback@anthropic.com and describe what you need, but leave the draft results out. Unpublished results are among the things you shouldn't send to that address, along with passwords, keys, and patient data.

Here is how Anthropic handles what you send: it uses Claude to summarize the feedback and shares the feedback within Anthropic. It may also use your feedback to improve its products and safety models.

To get more compute without waiting, you can connect a server, lab machine, or cluster to Claude Science, which is best for large or long-running jobs.